Domain-specific context reaches an agent in the Claude Managed Agents beta through `skills`, which supply it with progressive disclosure. Standardized third-party capabilities come from MCP servers, which are declared in `mcp_servers`. When the question is which tools the agent has available, whether they are custom tools, MCP tools or pre-built agent tools, all three kinds are combined in a single field, `tools`.